Which version of a Claude-powered app should be handed back after rounds of tuning against an eval? The one that won on the test split, since gains on the cases read during iteration are process and not result. The codebase is set to that version, and its test score is compared with the starting baseline's. The per-round runs have produced both figures already, so no new measurement is needed when the test split was scored each round. Their difference, the test-score delta, is the headline of the hill-climb.